The Clinical Trial Protocol Draft Generation demo skill for Claude writes an initial full protocol, and it structures that draft according to the formal FDA/NIH template for IND (Investigational New Drug) and IDE (Investigational Device Exemption) protocols. The draft covers a phase 2 or phase 3 trial and is based on the initial documentation supplied about a new medical device or investigational drug. The skill is a sample meant for customization.